"Could the notes and to-dos show up next to the call while it is still going?" A founder building a desktop tool for consultants puts this question to her only engineer, who has to sketch a design by Friday.

The Zoom plugin in Anthropic's knowledge-work-plugins repository describes such an app in its Meeting SDK Electron skill, as the "AI-assisted desktop meeting copilot" scenario. It runs in three steps:

1. The app joins the meeting via the Electron SDK, the form of Zoom's Meeting SDK for Electron desktop apps.
2. Raw data or AI-related modules feed AI services, which may be local or remote.
3. A side panel shows the live summary and the extracted action items.

The outline leaves the engineer two choices to make for the sketch: whether raw data or AI-related modules supply the input, and whether the AI service runs locally or remotely.